**The two endpoints of the Usage and Cost Analytics API**

Claude Platform's Usage and Cost Analytics API, which is in beta, reports an organization's historical consumption through two endpoints. One measures volume and the other measures money.

`GET /v1/organizations/analytics/usage` returns token counts by type. Its rows are ranked by the metric named in `order_by`. That parameter defaults to `total_tokens` and also takes `output_tokens`, `uncached_input_tokens`, `requests`, or `time`.

`GET /v1/organizations/analytics/cost` takes the same filters, dimensions, and time buckets as the usage endpoint. A dimension is a property that results are grouped by, such as model or workspace. The ranking choices differ: `order_by` on the cost endpoint defaults to `amount` and otherwise accepts `list_amount` or `time`.

Every cost row carries a `cost` object with four fields:

| Field | Meaning |
|---|---|
| `amount` | Cost after discounts, before any credits are applied |
| `list_amount` | Cost at list prices |
| `currency` | Always `"USD"` |
| `requests` | The request count |

Although the currency is US dollars, the unit of the two amount fields is the cent. They arrive as decimal strings with six decimal places, so `"41280.000000"` represents $412.80 USD. A report that prints that string behind a dollar sign overstates spend a hundredfold.

Direct HTTP calls to either endpoint need the `anthropic-beta: analytics-usage-cost-2026-08-24` header and an `anthropic-version` header. The SDK and the `ant` CLI send both automatically.